At the end of a sales training exercise, the trainer wants to warn the small groups that time is nearly up and then shut the groups down. The developer of the company's web meeting portal needs one call for the warning and one for the shutdown.

The Breakout Rooms reference in the Zoom plugin, part of Anthropic's knowledge-work-plugins repository, shows both for the Zoom Web SDK. `ZoomMtg.BreakoutRoom.broadcast` sends a broadcast message, with its text passed in the `message` parameter:

```javascript
ZoomMtg.BreakoutRoom.broadcast({
  message: 'Please return to the main room in 2 minutes',
  success: (response) => console.log('Broadcast sent:', response),
  error: (error) => console.error('Error:', error)
});
```

`ZoomMtg.BreakoutRoom.closeBreakoutRooms` closes the breakout rooms, the smaller groups that participants were split into. Its example passes only the two callbacks:

```javascript
ZoomMtg.BreakoutRoom.closeBreakoutRooms({
  success: (response) => console.log('Rooms closed:', response),
  error: (error) => console.error('Error:', error)
});
```